A test is worth running for a feature that nobody has verified, while a feature known to be missing calls for a different approach. On Claude Models on Google Cloud (Anthropic managed), the untested case should be tried out before an application relies on it, unless the feature's own docs page names the platform; Managed Agents webhooks fall in that unconfirmed group. The missing case, with a plain "not supported" status, is MCP tunnels.